**What `read_only_roots` blocks**

`read_only_roots` affects two tools, `write` and `edit`: both refuse any path under a directory on the list. It is an option of `AgentToolContext`, the execution context for tool calls in the SDK helpers for self-hosted Claude Managed Agents environments (beta). TypeScript spells it `readOnlyRoots` and Go spells it `ReadOnlyRoots`. Treat it as a guardrail for the file tools rather than as a sandbox, since it puts no constraint on commands that the agent runs through `bash`.